**Q: Checking my types before I write the setup code: in the Zoom Meeting SDK React Native wrapper, both the init call and the "is it initialized" check resolve to a boolean, correct?**

Correct. According to the Wrapper API Reference in the Zoom plugin, a partner-built Claude plugin in Anthropic's `knowledge-work-plugins` repository, the two methods share a return type:

```ts
initSDK(config): Promise<boolean>
isInitialized(): Promise<boolean>
```

Each hands back a promise, meaning the boolean arrives when the promise resolves and is not returned directly, so even `isInitialized()` has to be awaited or otherwise handled as a promise. The signatures differ in their arguments: `initSDK` takes the init config, while `isInitialized` takes nothing. Among the wrapper's six listed methods, only these two resolve to a boolean.